**How did L'Oréal pick Claude?**

By testing it across the company's own use cases. For conversational analytics, where employees ask data questions in natural language, L'Oréal ran extensive hands-on testing to validate Claude's performance. It also relied on automated evaluation. Thomas Menard, Head of Agentic Platform and LAB at L'Oréal, put it this way in the Claude Platform case study: "Our auto evaluation capabilities, such as LLM as a judge, have proven many times the superiority of Claude models for a various number of use cases, particularly for the most complex ones." That verdict is L'Oréal's own, based on its evaluations.